"Waive the fee or we're leaving," a hotel group's operations lead tells Sofia, a support agent at a reservations software firm. She can't approve a waiver and wonders whether to bring in her boss.

She should, according to the `/draft-response` skill in the customer-support plugin of Anthropic's knowledge-work-plugins repository. It lists five cases in which an agent escalates to their manager:

- The customer threatens to cancel or significantly downsell (move to a smaller purchase).
- The customer requests an exception to policy that the agent can't authorize.
- An issue has been unresolved for longer than the SLA (service level agreement) allows.
- The customer requests direct contact with leadership.
- The agent has made an error that needs senior involvement to resolve.

Sofia's case meets the first two: a threat to cancel and a policy exception beyond her authority.